On Monday morning the sales team at a furniture wholesaler notices that a connector they used all last quarter is gone from their Claude organization. The operations manager wants to know whether it was deliberately removed, and by whom, before anyone sets it up again.

A removal leaves a record in the activity feed of Claude's Compliance API. The `mcp_server_deleted` activity (the `McpServerDeleted` object) means that an MCP server was removed from the organization. He asks an engineer to run:

```
GET /v1/compliance/activities?activity_types[]=mcp_server_deleted
```

Every matching activity has `mcp_server_id` and `mcp_server_name`, so the missing connector can be found by its display name, and the `actor` field shows who carried out the removal. The engineer keeps paging until `has_more` is `false`, since a short page doesn't mean the list has ended.